**New admin here. When an idle chat expires, is it only the messages that go, or the attachments too?**

More than the messages. When automatic deletion in Claude Desktop on third-party (3P) removes a chat under `chatSessionRetentionDays`, it deletes the chat, the chat's copies of attached files, its outputs, and the live artifacts that Claude created in it. A live artifact is an interactive page.

Two kinds of artifact can outlive the chat: those still in use (version 20.10192.0 or later) and those that several chats changed (version 20.3155.0 or later).

You may also find older leftovers. The live artifacts of chats that were deleted before Claude Desktop 4.16336.0 stay on the device.